**`POST /v1/environments/{environment_id}/work/{work_id}/stop`**

Stop Work is an endpoint in the Claude API beta reference that stops a work item in an environment, initiating a graceful or forced shutdown. It uses the POST method. The path contains the environment's ID and the work item's ID and ends in `/stop`:

```
POST /v1/environments/{environment_id}/work/{work_id}/stop
```